**Get Work Item: fields in the example 200 response**

Get Work Item, the beta Claude API endpoint for one unit of work in a self-hosted environment, has an example 200 response that includes `id`, `type`, `environment_id`, `state`, `data`, `metadata` and `secret`. The `data` object has its own `id` and `type`, and `metadata` holds key-value pairs. The excerpt omits the lifecycle fields.

```json
{
  "id": "id",
  "data": {
    "id": "id",
    "type": "session"
  },
  "environment_id": "environment_id",
  "metadata": {
    "foo": "string"
  },
  "secret": "secret",
  "state": "queued",
  "type": "work"
}
```